**What happens if I just ignore the LSP plugin recommendation?**

*I usually walk away while Claude Code works, so I miss that plugin dialog. Lately it has stopped showing up altogether. Did I break something?*

Most likely you reached the ignore limit. When you pick no option in the **LSP plugin recommendation** dialog, which offers to install a language server plugin, Claude Code closes it after 30 seconds and records it as ignored. That count carries over from session to session. At five ignored dialogs, Claude Code stops recommending plugins, exactly as if you had chosen **Disable all LSP recommendations**.

To bring the dialog back, remove the `lspRecommendationDisabled` and `lspRecommendationIgnoredCount` keys from `~/.claude.json`.